# Evaluation protocol: choosing settings for Claude Opus 5.6 on your own tasks

**Aim.** Pick an effort level, an output limit, and prompt edits for an application moving to Claude Opus 5.6.

**Variable.** Effort is set with `output_config.effort`. A level name does not correspond to a fixed amount of thinking across models, so a value chosen for your previous model is not evidence for this one. Run `medium` first as the baseline, then several other levels.

**Measurements.** For every level, record quality, cost, and latency on tasks drawn from your real workload.

**Control for truncation.** Thinking is counted against `max_tokens` (`maxTokens` in Java and PHP, `MaxTokens` in C# and Go), so a tight limit can end a long turn early and make a level look worse than it is. Begin with 128,000 for agentic coding or 64,000 for other work at `xhigh` or `max` effort, and stream responses at those limits.

**Notes for graders.** Several differences from Claude Opus 5.5 are expected and call for prompt review:

| Observation on Claude Opus 5.6 | What to check |
|---|---|
| More concise writing | Whether the prompt asks for the length you need |
| More reading on research tasks | Whether that suits the task |
| Tool calls before any stated plan | Whether your workflow depends on seeing a plan first |
| Time estimates that assume the model does the work | Whether the prompt says that people will do it |

**Older prompts.** Instructions tuned for Claude Opus 5, Opus 4.8, 4.7, 4.6, 4.5, 4.1, or Claude Sonnet 5 should be compared with the prompting guidance for Claude Opus 5.5, in addition to the guidance for Claude Opus 5.6.